**Reaching a site that no plugin covers**

Maren studies river levels and wants Claude to read measurements from a regional water agency's website. Her workaround so far has been downloading the tables by hand and uploading them, because Claude can't get to the site.

Some Claude Science plugins look things up on public websites, but none of them covers Maren's agency. Claude Science (beta) can still be given access, and the route depends on the plan. On a Pro, Max, or Ultra plan, she looks for allowed websites or allowed domains in **Settings > Capabilities**. On Team and Enterprise plans, she asks an Owner.

Once the change is made, Maren asks Claude again. If it still can't reach the site, she waits a few minutes and starts a new chat.